Claude Code's primary workflow has two parts: the user describes a symptom, and Claude investigates and proposes a fix. A failing test is a typical case. The user pastes the error message into a prompt like this one, replacing the placeholder with the actual error text:

```
This test is failing: <paste the error>. Find the cause and fix it.
```

The prompt supplies only the symptom, and locating the cause is left to Claude.